**Getting schema-shaped answers from Claude in PHP via Bedrock**

*A tutorial used helper classes to define the shape of Claude's output. I'm on Amazon Bedrock with PHP SDK 1.22.0. Follow the tutorial as is?*

Not that part. The helpers for structured output in Anthropic's PHP SDK are `StructuredOutputModel` classes, and through at least SDK version 1.22.0 the Bedrock client, `MantleClient`, doesn't take them. A request sent through `MantleClient` has to describe the output format with a raw schema instead of a class.

`Foundry\Client`, the Microsoft Foundry client, has the same limit in those versions and also needs a raw schema. Since your 1.22.0 install falls within that range, write the schema directly.